A team has a Model Context Protocol (MCP) server running and needs to decide how Claude will reach it. One path is to build an MCP client, and instructions for that come from the protocol's own site, modelcontextprotocol.io, in its guide to building a client. For a team that simply wants to connect to MCP servers, the Claude Platform feature to look for is the MCP connector.